Seeing a server-held Claude conversation survive a 30-minute pause once is no basis for expecting it again. The Messages API picks a keep time whenever it stores a response, and the next pick might be different. It can go past 5 minutes but tops out at 1 hour, and you can't set it yourself. Design for 5 minutes and don't count on extra. This is how expiry behaves for message threads, which are in beta under the header `message-threads-2026-08-12`.